The AMD Skills plugin, found in the Claude marketplace, covers four kinds of task according to its listing. It can route image and audio through local AI on Ryzen AI. It can serve large language models (LLMs) on AMD Instinct GPUs with vLLM. Its third task is optimizing inference throughput with Hyperloom, and its fourth is analyzing GPU kernel and PyTorch trace performance.